**We plan to send inference to Microsoft Foundry rather than the Claude API. What does `cma-server` authenticate those calls with?**

It uses the inference credential, the credential that a self-hosted Claude Managed Agents server holds for its model calls to your inference provider. A Claude API key is only one form that it can take. It can also be your cloud provider's credential, or the token that your own model gateway accepts if you route calls through a gateway. Besides the default Claude API, model calls can go to Amazon Bedrock, Claude Models on Google Cloud (Google managed), Microsoft Foundry, or your gateway. Whichever form the credential takes, the server is its holder, and your applications and workers don't need it.